Token-cost charges can come from a moved project that nobody restarted by hand. In Claude Security, the Enterprise-plan beta for vulnerability scanning, a project whose schedule was on in the earlier version normally began continuous monitoring, where Claude keeps reviewing its code, within a day or two of moving. There were exceptions that arrived paused, such as projects whose code another project already covers. To halt the monitoring, the owner or a person with the Full role opens the project's menu and selects "Pause scans."